A program manager asked for a chart of daily Claude use per product, but the developer's first request to the Claude for Government Analytics API (beta) came back as one total for the whole week.

Two parameters decide how finely the rows are cut. `time_bucket_width` splits them over time: `1d` for UTC days, `1h` for hours. Without it, a row covers the whole range. `group_by[]` splits them by any of `actor` (the member), `product`, and `model`. Without it, a row is a total. The developer sent neither.

For the manager's chart, this query string on the `/usage` path gives rows per day and product:

```
starting_at=2026-10-31T00:00:00Z&ending_at=2026-11-07T00:00:00Z&time_bucket_width=1d&group_by[]=product
```

`ending_at` is required whenever `time_bucket_width` is sent. Appending `&group_by[]=model` would split each of those rows again by model.